To give a Slack workspace or channel an existing Claude Tag bundle without opening the bundle first, an Owner or Claude Tag admin can work from the place's side. The **Channels** tab leads to the workspace's or channel's page. There, under **Claude's access**, selecting **Add** and then **Bundle** lets the admin pick which one to attach. Anyone joining a public channel receives what its attached bundle grants, which is why private channels are the right home for elevated credentials.